**If I report a bug to `@Claude` in Slack, how far does it actually go? Do we need Sentry first?**

In the "Fix bugs" use case of Claude Tag (Claude in Slack), which is meant for engineering teams, Claude takes three steps. It reproduces the bug, opens a draft pull request, and follows CI (your continuous integration checks) to green. The required connection is GitHub, which an admin links for the channel. Sentry is optional, and so is Datadog, so you can begin without either of them. If you're unsure whether GitHub is linked where you are working, ask `@Claude what can you access from this channel?` and have an admin add it if it's missing.